**Q: Do I have to hold an SSE stream open to see what my Managed Agents session did? I'm in Ruby and just want to check in now and then.**

No stream is required for that. The Anthropic Ruby SDK also lets you poll a Managed Agents session's events by listing them:

```ruby
client.beta.sessions.events.list(session.id).auto_paging_each do |event|
  puts "#{event.type}: #{event.id}"
end
```

The `list` call takes the session ID and returns paged results. Calling `auto_paging_each` on the result walks through those pages for you, so the block runs for each event without any paging code of your own. Every event carries a `type` and an `id`. If you branch on the type, note that it is a Ruby Symbol: compare with `:"agent.message"`, since the plain string will not match.